**Is passage-level sourcing eligible for HIPAA readiness?**

A review of Claude API data handling may ask whether requests that return supporting passages from documents are eligible for HIPAA readiness. The answer is yes for the Messages API endpoint, `/v1/messages`, which is the applicable endpoint. These passage references, enabled by setting `"citations": {"enabled": true}` on a `document` content block, come from the citations feature, and its HIPAA status is Eligible.